Adding an example to match and asking Claude Cowork to flag uncertainty are two practices for getting a better draft, such as a vendor negotiation brief. For the first, drop an example you like into the working folder, and Cowork matches its structure and voice. For the second, add "flag anything you're not confident about" to the prompt, which tells you where to look first when you review the draft.